Signing out of the `ant` CLI can hand OAuth tokens to a proxy or gateway. Since version 2.9.0, revocation goes to the `base_url` saved in the profile, and otherwise to the host in `ANTHROPIC_BASE_URL`. Running `env -u ANTHROPIC_BASE_URL ant auth logout` avoids that exposure. PowerShell has no `env` command, so open a new window and enter `$env:ANTHROPIC_BASE_URL = $null; ant auth logout`, which clears the variable in that window. Besides revoking, `ant auth logout` removes the active profile's tokens, and its `--all` flag deletes all profiles.